**Lab exercise: time a single Claude request in Python**

*Goal.* Measure one call with middleware from the Anthropic Python SDK. Middleware is a function that wraps the sending of each request.

*Step 1.* Write the timing function. It reads `request.method` and `request.url` from the request, and `status_code` from the value that `call_next(request)` returns.

```python
import time
from typing import Any

from anthropic import Anthropic, APIRequest, APIResponse, CallNext


def timing_middleware(request: APIRequest, call_next: CallNext) -> APIResponse[Any]:
    started = time.perf_counter()
    response = call_next(request)
    elapsed = time.perf_counter() - started
    print(request.method, request.url, response.status_code, elapsed)
    return response
```

*Step 2.* Given an existing `Anthropic` instance named `client`, attach the function to one call only:

```python
message = client.with_middleware(timing_middleware).messages.create(
    model="claude-opus-5-6",
    max_tokens=1024,
    messages=[{"role": "user", "content": "Hello, Claude"}],
)
```

Any middleware already on `client` also runs for this call, and `client` stays as it was. The object that `with_middleware()` returns is a copy sharing the original's HTTP client, so do not close it.

*Step 3.* Interpret the output. Each printed line describes one attempt. When the SDK retries automatically, the retry goes through the middleware again and is timed separately, while `message` is assigned only after the last attempt.

*Extension.* Prepare a version for `AsyncAnthropic`, which accepts async middleware only. Use `async def`, write `await call_next(request)`, and switch to the `AsyncCallNext` and `AsyncAPIResponse` types.